User recordings in Zoom sub accounts are viewed and managed through a classic OAuth scope whose API list leaves out Get a meeting transcript. The list does include managing recording registrants and registration questions, getting and updating meeting recording settings, deleting and recovering recordings, and the calls Get meeting recordings, List archived files, List an account's recordings and List all recordings. The Zoom plugin's `classic-scopes.md`, in Anthropic's knowledge-work-plugins GitHub repository, identifies this scope as `recording:master`.